**Memo to the platform team: can our support bot adopt keep-tail compaction?**

Our bot runs the standard on-demand compaction loop, which has the API summarize a whole conversation once it grows large. Support staff report that exact wording from the customer's latest messages matters. Keep-tail compaction addresses this: older turns become a summary, and the last few turns follow it verbatim.

**Engineering effort.** Two steps of the loop change. Today we send the full history for compaction and replace it with the returned message. Afterward we would send only the older messages and rebuild the history as the returned message plus the kept turns. Our `stop_reason` check, the way we continue from a summary and all later requests remain as they are.

**What we give up.** Kept turns are not shortened at all, so every additional turn we preserve reduces the room that compaction recovers.

**Where it runs.** The feature is in beta on the Claude API, Amazon Bedrock, Claude Platform on AWS, Claude Models on Google Cloud (Google managed) and Microsoft Foundry. It is in beta on Amazon Bedrock's `bedrock-runtime` as well, where calls use the InvokeModel API and put `compact-2026-09-04` in the request body.

**Supported models.**

- Fable: `claude-fable-5-2`, `claude-fable-5-1`, `claude-fable-5`
- Mythos: `claude-mythos-5-2`, `claude-mythos-5-1`, `claude-mythos-5`, `claude-mythos-preview`
- Opus: `claude-opus-5-6`, `claude-opus-5-5`, `claude-opus-5`, `claude-opus-4-8`, `claude-opus-4-7`, `claude-opus-4-6`
- Sonnet: `claude-sonnet-5-6`, `claude-sonnet-5-5`, `claude-sonnet-5`, `claude-sonnet-4-6`
- Haiku: `claude-haiku-5-5`

Platform coverage is not identical for every model. Claude Opus 5.6, for instance, is supported on the Claude API and `bedrock-runtime` but is absent from the Amazon Bedrock Messages API list, so we should confirm our model and platform as a pair.